The ZDR (zero data retention) eligibility of Dreams in Claude Managed Agents is "not eligible", with a single exception for self-hosted Managed Agents under Legacy ZDR. Dreams, a research preview on the Claude API, have Claude curate agent memory from past session transcripts. Sessions are stateful resources, and their transcripts persist until the developer deletes them.